Two questions settle which web tools an agent in Claude Managed Agents should get. Must it discover pages? Then enable `web_search`, which searches the web for information. Must it read a URL? Then enable `web_fetch`, which fetches the content at that URL. A "no" leaves the matching tool off, because `enabled: true` is meant only for a web tool the job needs. Where the sites can be named ahead of time, put them in `allowed_domains`, and under `limited` networking in the environment's `allowed_hosts` too.